**Making a batch job reject mismatched thinking**

Consider a nightly job that trims old tool results from transcripts and submits them to Claude Fable 5.2 through the Message Batches API. The trim invalidates later thinking blocks under preserved thinking, yet with the check's behavior field left out, no item fails for that reason and no diagnosis header comes back. The failing blocks are dropped; some models can let them through instead. A developer who prefers a failed item to that silent handling sets the field, which takes `drop_block` or `error`, to `"error"`.